The docx skill tutorial `docx-js.md`, in the resume-generator demo of anthropics/claude-agent-sdk-demos, says to apply table borders in the `docx` JavaScript library to individual `TableCell` elements and not to the `Table` itself. Its example defines one border style, assigns it to all four sides, and hands the resulting object to each cell's `borders` option:

```javascript
const tableBorder = { style: BorderStyle.SINGLE, size: 1, color: "CCCCCC" };
const cellBorders = { top: tableBorder, bottom: tableBorder, left: tableBorder, right: tableBorder };

new TableCell({
  borders: cellBorders,
  width: { size: 4680, type: WidthType.DXA },
  children: [new Paragraph({ children: [new TextRun("Regular data")] })]
})
```